An Enterprise Admin API key is the credential needed to begin using the Plugins API, which lets Claude Enterprise admins manage their organization's plugins from their own tools. Anthropic's setup instruction is to have the organization's primary owner create this key. The key is created in Organization settings > API. The Plugins API itself is available to eligible Claude Enterprise organizations.